**Port IO: a Claude marketplace plugin for Port's catalog**

Port IO is a plugin listed in the Claude marketplace at claude.com/marketplace/plugins/port-io. It connects two parts of Port, its context lake and its software catalog, directly to Claude. The listing carries the tagline "Search your context lake and safely run actions," and it offers an "Add to Claude" link that opens in a new tab.

The tagline has two halves, searching and acting, and the capabilities that the listing describes divide along the same line.

On the searching side, the listing says that users can query services, dependencies and ownership using natural language. A question about who owns a service, or about what a service depends on, can therefore be put to Claude as an ordinary sentence. The listing also says that users can analyze scorecards, one of the kinds of object that Port holds, along with service health.

On the acting side, the plugin goes beyond reading. According to the listing, users can execute governed self-service actions and workflows with built-in guardrails. The terms "governed" and "built-in guardrails" are the listing's own description of how these actions run, and they correspond to the word "safely" in the tagline.

Taken together, the listing presents Port IO as one connection through which Claude can look up information held in Port, analyze it, and carry out the actions and workflows that Port makes available.